**We're moving from one agent to several. Do Agent Skills still apply, or are they a single-agent thing?**

They apply to both. Anthropic's guide "Building effective AI agents" says Agent Skills, its term for modular capability packages, integrate with single-agent and multi-agent architectures. In a single-agent system, Skills extend the agent's baseline capabilities. In a multi-agent system, different agents can be configured with different skills based on their specialization: a financial analysis agent might use risk assessment skills while a customer support agent uses CRM integration skills. The guide adds that you can update skills independently without rewriting agent logic, share them across multiple agents, and scale capabilities as your organization's needs evolve.